Mei-Ling builds an analysis assistant for herself with Claude's TypeScript Agent SDK. Every new session she raises the effort level by hand, and she wants the model she is using to start at her preferred level from now on.

She can call `updateSettings()` on the `Query` object with the `"userSettings"` source and an `effortLevel` string. The SDK saves it as the default effort level for the session's current model, under `modelSettings` in her user settings file. The default is tied to that model.

Three limits apply. This source requires TypeScript SDK v0.3.277 or later, which bundles Claude Code v2.1.277. Passing `max` writes nothing, because `max` is session-only and can't become a saved default. The session that makes the call also keeps its current effort level; `applyFlagSettings()` is the method that changes the running session.